**Q: The client sends the progress token inside `_meta`, so I've been putting it in `_meta` in my server's progress notifications too. Is that right?**

No, the notification places it differently. In Model Context Protocol (MCP) version 2026-07-28, the request carries the token in `params._meta`, but the progress notification puts `progressToken` directly in `params`, beside the other values:

```json
{
  "jsonrpc": "2.0",
  "method": "notifications/progress",
  "params": {
    "progressToken": "abc123",
    "progress": 50,
    "total": 100,
    "message": "Reticulating splines..."
  }
}
```

This example reports 50 out of 100 for the request that was tagged `"abc123"`, with a short status text. The token must be the same one the client originally sent, while `total` and `message` are optional.